The status of server-side fallback on Claude Platform is beta, and its beta header is `server-side-fallback-2026-07-01`. The feature retries a refused request on another model within one API call. Two platforms offer it, both in beta: the Claude API and Claude Models on Google Cloud (Anthropic managed). In the Python SDK, the header value goes in the `betas` list of `client.beta.messages.create`:

```python
betas=["server-side-fallback-2026-07-01"]
```